**Q:** With Claude Code sandboxing on, which permission modes prompt me about an unknown host, and which one simply refuses?

**A:** Manual and `acceptEdits` modes prompt you, and `dontAsk` mode refuses. Bash sandboxing leaves two requests to your permission mode, and these modes handle them as follows:

| Permission mode | Host you haven't allowed | Unsandboxed command needing approval |
| :- | :- | :- |
| Manual, `acceptEdits` | You're asked | You're asked |
| `dontAsk` | Blocked | Denied |

This applies in both sandbox modes, even with an empty list of allowed domains. A denied domain, `strictAllowlist`, or the managed `allowManagedDomainsOnly` setting can refuse a host before the mode sees it, and some unsandboxed commands can skip approval.